**Q: How do I start one commerce-agents demo, and where are the ports documented?**

In Anthropic's anthropics/commerce-agents repository, one script starts any of the four example verticals (retail, travel, telecom or entertainment). Pass it the vertical's name:

```bash
python scripts/run_demo.py <vertical>
```

For instance, `python scripts/run_demo.py travel` brings up the ACME Travel demo.

Port numbers are in each vertical's own README. That same file suggests prompts to try on both surfaces, meaning the customer storefront and the merchant side, and it describes what that vertical adds to the repository's shared libraries. Read the README of the vertical you are launching before you open a browser.